**Three AWS credentials in one batch results request**

On Claude Platform on AWS, the example call to Retrieve Message Batch results authenticates with AWS credentials and sends no Anthropic API key. An access key ID and secret access key sign the request, while a session token rides along in its own header, `x-amz-security-token`:

```bash
--aws-sigv4 "aws:amz:$AWS_REGION:aws-external-anthropic" \
--user "$AWS_ACCESS_KEY_ID:$AWS_SECRET_ACCESS_KEY" \
-H "x-amz-security-token: $AWS_SESSION_TOKEN"
```

This signing method is AWS SigV4, and the service named in the signature is `aws-external-anthropic`.